A freelance developer maintains a tutoring app that sends Claude much the same instructions over and over. He has read that caching can help, but he has never seen it done well and doubts that his own setup is any good. He would rather watch a strong example than guess.

Anthropic's Code with Claude session "Getting more out of Claude Platform" covers this. Its description promises that through live demos "you'll see what great prompt caching looks like." The demo is one part of a session framed around cutting cost, managing context and boosting intelligence with Anthropic's latest platform capabilities. For the developer, the format matters: the session shows prompt caching live, which gives him a model of good practice to hold up against his tutoring app.